An engineer on a museum's audio-guide project is sketching an architecture diagram. He wants Claude to call tools that live on a back-office machine, and he needs to know how many moving parts to draw and which address Claude would use.

The local Docker Compose quickstart for MCP tunnels on Claude Platform (research preview) gives a small answer. The tunnel stack is two containers: the proxy, run as the `mcp-proxy` service, and `cloudflared`. A sample MCP server, which offers a tool Claude can call, runs alongside them as a third service.

With everything running, Claude reaches the sample server at this address:

```
https://echo.<your-tunnel-domain>/mcp
```

The placeholder stands for the domain shown for his tunnel in the Claude Console. Nothing on the back-office machine listens on a public port.